`max_tokens` is the limit in an Anthropic API request that can cut off Claude's response partway through a tool use block. When the response hits the limit there, the tool use block comes back incomplete. The remedy recorded in the evaluation log of the Claude Cookbook guide "Retrieval augmented generation" (published July 2, 2024) is to retry the request with `max_tokens` set to a higher value.